A high school teacher keeps a classroom project on Anthropic's separate design site. He is thinking of transferring it as a trial, looking at the result, and switching back if he prefers the old copy.

That trial won't work with Claude Design. The transfer option, called Move to Claude, is chosen by a project's owner inside the project on the standalone site at claude.ai/design. Anthropic's changelog entry of December 1, 2026 states that a move can't be undone and that the original becomes read-only, so it can no longer be edited. Once the teacher chooses Move to Claude, there is no switching back. The other way to keep the project is to download it as a ZIP with its files. Waiting has a limit too, because the standalone site closes on December 14, 2026.